**`CLAUDE_CODE_DISABLE_TERMINAL_TITLE` and session status in Claude Code**

`CLAUDE_CODE_DISABLE_TERMINAL_TITLE` is a Claude Code variable that also affects status reporting. When it is set to `1`, Claude Code doesn't check whether the terminal supports the OSC 7501 Program Status Protocol, and it doesn't report session status. A terminal that implements the protocol then can't show whether the session is working, waiting on you, or done. Unset the variable to see status; reporting also requires Claude Code v2.1.295 or later.